**Inheriting error handling written for an older method**

Tomás has just joined a ticketing startup and taken over an iPhone app with Zoom support built in. He finds that his predecessor handled errors from the Zoom service through a single method that is now deprecated, and he wonders what should be there instead.

In the Zoom plugin for Claude, a partner-built plugin in anthropics/knowledge-work-plugins, the contact-center skill's iOS Common Issues page names this problem "Error Callback Signature Drift." A callback signature is the name and parameter list of a method that the SDK calls in the app. According to the page, the drift is caused by implementing only the deprecated callback signature.

The page's fix is to implement this callback:

```
onService:error:detail:description:
```

It also says to keep compatibility wrappers as needed. Tomás adds `onService:error:detail:description:` to the app and retains compatibility wrappers where the app still needs them.